Sana is demonstrating a C# travel-planning chatbot at a meetup and wants Claude's answer to appear on the projector as it arrives rather than all at once at the end.

Streaming handles this. Her chatbot is a Model Context Protocol (MCP) client, a program that lets Claude use tools on an MCP server. The C# client tutorial (.NET 10.0 or higher) sends each user query with `GetStreamingResponseAsync` and writes the reply to the console piece by piece:

```csharp
await foreach (var message in anthropicClient.GetStreamingResponseAsync(query, options))
{
    Console.Write(message);
}
Console.WriteLine();
```

`anthropicClient` is the Microsoft.Extensions.AI `IChatClient` made from an `AnthropicClient` with `.AsIChatClient("claude-haiku-5-5")`. `query` is the line the user typed, and `options` is the `ChatOptions` object carrying the server's tools. `Console.Write` prints each item without a line break, and the final `Console.WriteLine()` ends the line before the next prompt.